**Where a rule about hand-written code goes in the Anthropic TypeScript SDK's contributor guide**

A new rule about hand-written code in the Anthropic TypeScript SDK has one place in the contributor guide, because the rest of that guide is output of the repository's generator. Edits to the generated text are made in the generator, not in the file. The place reserved for rules on hand-written code carries the heading "This repository's own rules", and the guide is the CLAUDE.md file in anthropics/anthropic-sdk-typescript.